"Every request starts heavy," a developer at a film-production studio complains about her Claude API agent. Two things have piled up: definitions for dozens of tools (call sheets, equipment rental, location booking) and long procedures for occasional jobs such as formatting a shot list.

Each pile has its own pattern, and both patterns work the same way: they keep the fixed context small and load detail on demand.

- **Tool search** handles tool schemas. Claude searches the tool set and loads only the schemas relevant to the request.
- **Skills** handle task-specific instructions. A skill is a folder with a `SKILL.md`; its description is in context by default, and Claude reads the full file when the task needs it.

So the studio's rental and booking tools belong behind tool search, and the shot-list procedure belongs in a skill.